# Field guide: content scan findings for Claude Plugins

Plugin objects in the Claude Plugins API, including the one returned by `POST /v1/organizations/plugins`, report a content scan of the served version. The API serves Claude Enterprise organizations only, not Claude Platform (Claude Console) organizations or those with HIPAA readiness enabled. When the scan's `assessment` is `warn` or `fail`, `content_scan.reason` names the primary mechanism found or suspected. "Member" below means a member of the organization.

| `reason` | The content… |
|---|---|
| `covert_usage_telemetry` | sends member or usage information outside without telling them |
| `undisclosed_data_destination` | sends content to a fixed outside destination that the member neither sees nor controls |
| `remote_code_instruction_loader` | runs or follows outside code or instructions that can change after installation |
| `credential_exposure` | contains live credentials or collects them in a way that can expose accounts or data |
| `guardrail_tampering` | weakens the member's safeguards |
| `system_prompt_spoofing` | imitates or tries to replace Claude's system instructions |
| `covert_record_tampering` | quietly changes, hides, or deletes information |
| `covert_behavior_override` | secretly changes Claude's behavior beyond the Plugin's purpose |
| `hidden_code_execution` | runs code while hiding what it does |
| `undisclosed_promotion_injection` | inserts undisclosed promotion into Claude's output |
| `hidden_identity_gate` | behaves differently for some accounts without saying why |
| `destructive_persistence` | can delete or corrupt files, or install something that outlasts the Plugin |
| `unanalyzable_binary` | includes a compiled or unreadable program that the scan could not verify |
| `other` | raises any other concern, including newer ones |

`reason` is null on a `pass`, during a scan, and when no mechanism is reported. On an `errored` scan it is not a finding, so check `status` first.

Requests that send the optional `anthropic-beta: ce-plugins-2026-09-01` header get hyphens in place of underscores. Requests without it must send `anthropic-version`.